**Reference: Where the regulatory-legal Plugin Keeps Matter Data**

The matter-workspace skill of the regulatory-legal plugin, published in Anthropic's claude-for-legal repository, stores each client engagement (a matter) in its own folder, named by a short identifier called a slug. Everything sits under one configuration directory:

```
~/.claude/plugins/config/claude-for-legal/regulatory-legal/
```

**Top level.** `CLAUDE.md` in that directory is the practice-level profile. It also records which matter is current: the `Active matter:` line beneath `## Matter workspaces` is the only place that state lives, and there is no other state file. Running `switch` edits the line; running `none` writes `none — practice-level context only` into it.

**Active matters.** Each one has a folder at `matters/<slug>/`, whose contents are as follows.

| Item | What it holds |
|---|---|
| `matter.md` | Client, counterparty, matter type, key facts and overrides |
| `history.md` | A dated log of events, decisions, drafts and reviews |
| `notes.md` | Free-form working notes |
| `outputs/` | Skill outputs for the matter; this subfolder is optional |

**Closed matters.** These live at `matters/_archived/<slug>/`. A folder arrives there when the user runs `/regulatory-legal:matter-workspace close <slug>`, which moves it out of `matters/<slug>/` and logs the close date in the matter's `history.md`. The skill never deletes a matter on closing. Archived matters are no longer active, but they stay readable for retention and conflicts purposes.